An `invalid_auth` failure from Slack's `chat.postMessage` is what happens when the App-Level Token is used. That token, prefixed `xapp-` and found at Basic Information → App-Level Tokens, is meant for the Socket Mode WebSocket alone. Posting replies, as the Slack × Claude Managed Agents bridge in Anthropic's claude-quickstarts does, takes a different token. To make it appear on the OAuth & Permissions page, add one or more bot scopes and then install or reinstall the app to the workspace. It is the Bot User OAuth Token, which starts with `xoxb-`.